Binder-gauntlet, Anthropic's skill for designing and checking de novo miniprotein binders, limits what its design dossier may claim from the controls. The wording in `references/honest-limits.md` reads: "The controls show the pipeline is not trivially fooled — it separates a known binder from scrambled and decoy sequences — not that these designs bind." The controls therefore say something about the checking pipeline, while binding by the new designs remains unshown.